"Why is the old pricing bot back in the list?" a developer at a used-bookstore marketplace asks. She had archived that agent last week, and the team has since restored an older database backup of self-hosted Claude Managed Agents.

A restore returns four kinds of records to their state in the backup: agents, environments, vault credentials, and sessions. The archiving happened after the backup, so the restored database has no trace of it. The remedy is to repeat each later change, which here means archiving the pricing agent again.

The time to do it is after the old server starts and before the sandboxes do, from a terminal whose client points at the server. The environment keys that workers authenticate with roll back too and need their own correction with `cma-server-admin`.